**`CLAUDE_AX_STARTUP_QUIET_MS`**

`CLAUDE_AX_STARTUP_QUIET_MS` controls how many milliseconds Claude Code, in screen reader mode, holds the first interface render after the startup confirmation line. The hold lets your screen reader speak that line in full before new output interrupts it. The default is `3000`, and `0` renders immediately. Claude Code caps the hold at `600000` (10 minutes), and your first keystroke ends it early. The variable is ignored in project and local settings and requires Claude Code v2.1.217 or later.

```bash
export CLAUDE_AX_STARTUP_QUIET_MS="6000"
claude
```